# Questions and answers: controlling and reviewing BigQuery jobs

The answers here draw on the BigQuery REST reference in the bigquery-api skill, part of Anthropic's claude-tag-plugins repository. The placeholder `{p}` is the project.

**How can a query's billed bytes be limited?**
Set `maximumBytesBilled` in the job's `configuration.query` object, for example `"maximumBytesBilled": "1000000000"`. The cap is hard: the job fails instead of exceeding it. The skill's reference calls this a cheap guardrail.

**How can a query avoid the concurrent-query limit?**
Set `priority` to `BATCH`. The job is then queued with no concurrency limit, and the trade-off is that it may wait. The default, `INTERACTIVE`, counts against the limit.

**Where is a finished query's usage reported?**
It appears in `statistics.query`. The byte counts are `totalBytesProcessed` and `totalBytesBilled`. The same object has `cacheHit`, `totalSlotMs`, `numDmlAffectedRows` and a stage breakdown named `queryPlan`.

**How are running jobs found?**
Call `jobs.list` (`GET /projects/{p}/jobs`) with `stateFilter` set to `running`; its other values are `pending` and `done`. The `projection` parameter is `minimal` or `full`. The method also accepts `allUsers`, `minCreationTime`, `maxCreationTime`, `parentJobId`, `maxResults` and `pageToken`.

**Is cancellation guaranteed?**
No. `jobs.cancel` (`POST /projects/{p}/jobs/{jobId}/cancel`) is best-effort.

**What does deleting a job do?**
`jobs.delete` (`DELETE /projects/{p}/jobs/{jobId}/delete`) removes the metadata for a job that has finished. Both this method and `jobs.cancel` take a `location` parameter.